**BM25 fixed my exact-ID lookups. Should I drop semantic search and go lexical only?**

Anthropic's Claude with Google Cloud's Vertex AI course takes the hybrid route and keeps both, because each one contributes something different to a retrieval-augmented generation (RAG) pipeline. Semantic search, built on embeddings and vector databases, brings contextual understanding by matching on meaning. Lexical search with BM25 (Best Match 25) brings the precision of exact term matching, which is what finds an identifier such as "INC-2023-Q4-011".

Hybrid search runs the two in parallel on the user's question and merges their results, so the final set benefits from both meaning-based matches and exact-term matches.